**Q: We decide things in discussion and then someone has to go off and file the tickets. Does Linear with Claude do anything about that gap?**

Linear's Claude Marketplace listing addresses it under the heading "Turn conversations into work." It says teams can create issues, organize projects, and update plans without switching away from the discussion. So the listing covers more than filing tickets: project organization and plan updates are included too, and all three can happen while the team stays in the conversation. Linear is listed there as a product development system "Powered by Claude," meant for engineering, product, and design teams that plan and build software together.